The Claude Console's **Connect storage** dialog serves the Amazon S3 setup for customer-owned storage, which is part of Enterprise Frontier Safeguards (EFS) and is in beta. An Organization Admin gets the setup file from this dialog, and the dialog also tests the setup that you built in your cloud account. The test result matters for what comes next: once the test passes, you can use the bucket in a workspace.